In the TypeScript Claude Agent SDK, `message.message` is the nested `BetaMessage` inside every assistant message that `query()` yields. It holds an `id` and a `usage` object of token counts, which together allow tracking usage per step, a step being one request/response cycle within a `query()` call. Python exposes the same two values as `AssistantMessage.message_id` and `AssistantMessage.usage`. Input and cache counts are accurate once duplicate IDs are skipped, while the per-step `output_tokens` value is a placeholder.

```typescript
if (message.type === "assistant") {
  console.log(message.message.id, message.message.usage.input_tokens);
}
```